Hiroshi supports four hundred developers at a manufacturer and doesn't want to change how all of them sign in on the same morning. He would prefer that the eight people on the tooling team try it first.

The change concerns Claude Code in the terminal, which his organization manages from the Enterprise Admin Console. The connection uses the `broker` flow, the operating system's Microsoft Entra sign-in, and Claude Code needs a browser sign-in in its place. A trial with one group is possible if the organization has a parent organization. Rather than using **Organization settings > Products > Claude Code**, Hiroshi opens the tooling group's policy and goes to its **Claude Code** section. There he turns on both **Allow sign-in from Claude Code in terminals and IDEs** and **Allow Claude Code to sign in with the browser instead of the Entra broker**.